Nothing happens, and nothing is reported, when Claude Opus 5.5 asks a vineyard's Python automation to scroll its desktop harvest log. The routing function handles a few actions and silently returns `None` for the rest.

The computer use toolset (`computer_toolset_20260801`) on the Claude API has 17 member tools, and each call names its member. A Python dispatcher can route on that name with `match` and raise for anything it doesn't cover:

```python
def handle_computer_action(name, tool_input):
    match name:
        case "screenshot":
            return capture_screenshot()
        case "left_click":
            return click(tool_input.get("coordinate"))
        case "type":
            return type_text(tool_input["text"])
    raise ValueError(f"Unknown or unimplemented member: {name}")
```

The three helpers are the developer's own action handlers, and `type` takes its string from `tool_input["text"]`. The final `ValueError` covers both unknown and unimplemented members, and the calling code can catch it and send Claude an error result. Adding a `scroll` case fixes the harvest log.